`static_bearer` is one of three credential types that a vault can hold in Claude Managed Agents (beta). The other two are `mcp_oauth` and `environment_variable`. A vault is the feature that stores an agent's secrets, which include authentication for MCP servers and the API keys that CLIs or SDKs use. Every credential in a vault has one of these three types. SDK calls on `client.beta.vaults.*` carry the `managed-agents-2026-04-01` beta header automatically.